# Troubleshooting: Claude Code after a managed Bash sandboxing policy arrives

These entries cover problems that appear once an organization requires Bash sandboxing (operating-system limits on Claude's shell commands) in Claude Code through managed settings.

## Claude Code exits at startup

**Cause:** The policy sets `sandbox.enabled` and `sandbox.failIfUnavailable` to `true`, and sandboxing failed its startup check. This happens on native Windows, and on Linux or WSL2 when `bubblewrap` or `socat` is missing.

**Fix:** On Linux and WSL2, install both packages, and on Ubuntu check whether bubblewrap needs an AppArmor profile. On Windows, run Claude Code in WSL2, the only place sandboxing works there. A Mac needs no extra software. Deleting `failIfUnavailable` stops the exit, but Bash commands then run unsandboxed whenever the startup check fails.

## Commands are refused partway through a session

**Cause:** Sandboxing failed after startup. With `failIfUnavailable` set to `true`, Claude Code refuses sandboxed commands in that situation. Excluded commands, and commands the developer types after `!`, can still run.

## Claude Code in WSL2 does not pick up the policy deployed on Windows

**Fix:** Set `wslInheritsWindowsSettings` to `true`, either in the HKLM registry or in the Windows managed settings file, so that Claude Code in WSL2 reads the Windows policy.

## Git over SSH fails in sandboxed commands

**Cause:** The policy may deny `~/.ssh`:

```json
{
  "sandbox": {
    "credentials": {
      "files": [{ "path": "~/.ssh", "mode": "deny" }],
      "envVars": [{ "name": "GITHUB_TOKEN", "mode": "deny" }]
    }
  }
}
```

The sandbox blocks reads of each denied path, which can break git over SSH. A denied variable such as `GITHUB_TOKEN` is absent from the environment that Claude Code starts sandboxed commands with.